`ContentBlockParam::text()` adds text to a user message that also holds images or documents in the Anthropic Rust SDK (beta). The blocks are passed as an array to `MessageParam::user([...])`. Image and document blocks in that array are converted with `.into()`, while the text block is used as it is:

```rust
let question = MessageParam::user([
    ImageBlockParam::from_url("https://example.com/photo.jpg").into(),
    DocumentBlockParam::from_file_id("file_abc123").into(),
    ContentBlockParam::text("How do these compare?"),
]);
```

The resulting message is sent to the Claude API like any other user message.